A new laptop being prepared for Claude calls on Amazon Bedrock (`bedrock-runtime` endpoint) needs working AWS credentials first. The starting assumption is that the developer has signed up for an AWS account and set up programmatic access. Credentials can be looked up in the AWS dashboard under **Command line or programmatic access**, or configured with the AWS configure command. The tool to install before that step is the AWS CLI, at version `2.13.23` or later.